**"Workflow error: no usable subtasks were provided."**

This error text comes back when a call to the custom `Workflow` fan-out tool holds nothing runnable, for instance a missing `subtasks` key or a list of blank strings. Anthropic's Python orchestration mode example for the Claude API returns it with the error flag `True`. Formatting differences alone do not cause it: `["a", "b"]`, the same array encoded as a JSON string, and two lines of text all parse. `run_workflow` receives `block.input.get("subtasks", [])`, and the parser it calls is `normalize_subtasks`.

```python
all_subtasks = normalize_subtasks(raw_subtasks)
subtasks = all_subtasks[:MAX_TOTAL_SUBTASKS]
if not subtasks:
    return "Workflow error: no usable subtasks were provided.", True
```